**`base.yaml` and non-network rules**

`base.yaml` is the only origin of filesystem, Landlock and process rules in the openshell-policy reference (anthropics/claude-quickstarts). NVIDIA OpenShell fixes those rules at the moment a sandbox starts, so the design never grows them. Only network rules change in the middle of a Claude Managed Agents session, and a filesystem change goes into `base.yaml` together with a new signature.